**I inherited a Timebase Atlas domain from a colleague and have no idea how it's organized. Is there a way to get a readable walkthrough?**

The Timebase Atlas plugin on the Claude marketplace has a component for this called `explain-model`. It reads a Timebase Atlas domain or library and describes the structure in plain language. The explanation covers the type hierarchy, what each type carries and how the types relate to one another. It also identifies which libraries the model builds on; libraries in Timebase Atlas are shared sets of reusable definitions that several domains import. You can point it at a library as well as a domain.